**The best-cached tenth of production agent loops**

The top decile in Anthropic's production caching data is the tenth of agent-loop organization-days (one organization's usage on one day) that read the most input from the prompt cache. For the 14 days ending August 23, 2026, on the first-party Claude API, that group read 95.9% or more of input tokens for coding, and 94.2% to 94.8% for support, research, data and other agents. A separate six-hour sample looked at individual coding requests with 25 or more prior tool calls: 92% of input was read, 7% written and under 1% uncached.